**Is there a standard schema for test cases in a Claude app eval? Each request to our app includes a PDF and a user profile.**

No schema is required, and you shouldn't force one. The requirement is that every case carries everything the app's entry point consumes, so each of yours needs the prompt, the PDF and the profile.

Work it out by asking what one request carries besides the user's text. For many apps the input is just a prompt string. Others also take attached files or images, user metadata, summarized memory of prior conversations, or a conversation prefix. An agentic environment may need a path to a docker image or a workspace for the agent to run in.